**Q: "Deprecated" in one place, "available" in another. Which is it for Claude's extended thinking?**

*I'm auditing our Messages API calls, and I keep seeing both labels on extended thinking.*

Both labels are correct, because status is assigned per model and per platform. Extended thinking means sending `thinking.type: "enabled"` with a `budget_tokens` value, and only select models support it. On the Claude API, it is available for Claude Mythos Preview, Claude Opus 4.5 and Claude Haiku 4.5, and deprecated for Claude Opus 4.6 and Claude Sonnet 4.6. Cloud platforms list different subsets.

The feature as a whole is legacy. Claude 4.7 and later models reject it with a 400 error. For each call in your audit, record the model and platform, and move any model that accepts adaptive thinking over to it.